Kwame sells commercial cleaning contracts and explains his service to very different people each week. He suspects an AI assistant might just swap a few words around when asked to address a new audience, and he wants to find out before relying on it.

A versatility test answers this. In a conversation with Claude or another AI assistant, Kwame asks for three explanations of his topic in a single response: one for a customer who knows nothing about his service, one for a potential business partner, and one for a new employee he is onboarding. Then he reads the three side by side and asks whether the shifts in audience actually landed or whether only the vocabulary changed. He also notes which version was strongest. Because he knows his business well, he can judge each version directly and write down what he noticed.